**Q: My React video call on Zoom's Video SDK works, and now I want a "present my screen" button. What needs wiring up?**

Screen sharing in `@zoom/videosdk-react` is managed by the `useScreenshare()` hook, which returns two things: `ScreenshareRef` and `startScreenshare`. Pass the ref to a `LocalScreenShareComponent` through its `ref` prop, then begin sharing by calling `startScreenshare` from your button. The Zoom plugin's React Hooks reference calls it with an options object, `{ audio: true }`:

```tsx
const { ScreenshareRef, startScreenshare } = useScreenshare();

return (
  <div>
    <LocalScreenShareComponent ref={ScreenshareRef} />
    <button onClick={() => startScreenshare({ audio: true })}>
      Start Screen Share
    </button>
  </div>
);
```

Watch the capitalization: the hook is `useScreenshare`, with a lowercase "s" in "share", while the component is `LocalScreenShareComponent`.